**My template has colored boxes with instructions in them. I assume the pitch-deck skill has Claude type the data straight into those boxes?**

It tells Claude not to. The pitch-deck skill in Anthropic's anthropics/financial-services repository says that colored instruction boxes "show WHAT to create, not HOW to format." They are guidance from the person who set up the task, so Claude is instructed to delete them and build properly formatted content in their place. The order of work in this population phase also matters: Claude fills each section with its mapped content first, and then applies formatting to match the style of the template, using the skill's `formatting-standards.md` reference file.